An operations analyst is writing an onboarding guide and wants to state that every connector tool in Claude waits for a click of approval. He has searched the admin console for a switch that would confirm it and found nothing.

The Compliance API endpoint `GET /v1/compliance/organizations/{organization_id}/settings` has the relevant Boolean, `connector_tools_default_always_allow`. It reports whether members can choose "Always allow" for a connector tool. His empty search is not unusual, because some organizations do not have an admin switch for this setting.

A false value does not support the sentence that he planned. Even when it is false, connector tools can run without approval in some places, such as scheduled tasks. His guide can say that members cannot pick "Always allow", and it should name that exception. For Cowork and cloud sessions he also checks `cowork_mcp_always_allow_enabled`.